# The scope and lifetime of "Allow for this task" for designs and decks

Design and Slides let users of Claude Desktop on third-party (3P) ask Claude for designs and slide decks. In version 20.3155.0 or later, when Claude asks to create, save, or upload a file to a design or deck in a task, the user can choose **Allow for this task**. Claude then stops asking in that task for the same kind of change, within limits.

**Files covered.** From 20.10192.0, the choice for saves extends to files in folders that the user connected to the task, provided Claude can read the file in that task without asking. From 20.12914.0, the choice for uploads covers those folders too, and both choices cover files attached to the task. Claude still asks about a connected-folder file named like a file of passwords or keys, about attached files with some such names, such as `.env`, and while a hook could run when Claude reads a file. Versions before 20.12914.0 ask before each upload from outside the task's outputs folder, and versions before 20.10192.0 ask about every change that uses such a file.

**Duration.** From 20.10192.0, the choice for creating and saving survives an app restart, and it survives the same user signing out and in again. It ends when the task is deleted or another person writes in it. Where the sign-in doesn't name the user, as with an API key, signing out also ends it. The choice for uploads ends at the latest when the app quits, as every choice does before 20.10192.0.

**Removal.** An admin who sets `mcpPersistentAlwaysAllowEnabled` to `false` removes the choice. Claude Desktop then also offers **Allow for this session** instead of **Always allow** in Code.